Materials from Anthropic-run Code with Claude workshops are collected on GitHub in the repository anthropics/cwc-workshops, one directory per workshop. Anyone using them should know that they are unmaintained and closed to outside contributions. One of the directories, `ship-your-first-managed-agent/`, holds the sample for the workshop called "Ship Your First Managed Agent", whose own README repeats the warning: "Not maintained and not accepting contributions."